Allowing a host on a self-hosted Claude Managed Agents server lets it connect to a Model Context Protocol (MCP) server, but that MCP server may also ask for credentials. Those are stored with vaults, the feature for authenticating agents to MCP servers. When the MCP server relies on OAuth, its tokens go into an `mcp_oauth` vault credential. Encrypted storage, through an encryption key or a secret manager, is required for it. If the token endpoint's hostname is absent from `mcp.allowed_hostnames`, the agent loses access once the access token expires.